Tools travel separately from the model, token limit and messages when you set up an automated, streamed tool loop with Claude's C# SDK. They form the second argument of `client.Beta.Messages.ToolRunner`, which builds the beta tool runner:

```csharp
var runner = client.Beta.Messages.ToolRunner(
    new MessageCreateParams
    {
        Model = Model.ClaudeOpus5_6,
        MaxTokens = 1024,
        Messages = [new BetaUserMessageParam { Content = "What is 15 + 27?" }],
    },
    [calculateSumTool] // a tool you defined earlier
);
```

To read the output, write `await foreach (var stream in runner.Streaming())` and place a second `await foreach` over `stream` inside it. The sequence is nested, and every inner stream belongs to a single API call.